`CLAUDE.md` is a markdown file that Claude Code reads automatically at the start of every session. It can sit in the project root, in the home directory or in a subfolder. The file holds a project's conventions, commands and constraints, so you do not have to repeat them to Claude. The `/init` command explores the codebase and generates a starter `CLAUDE.md`, and `/memory` lets you view or edit the `CLAUDE.md` files that are in scope.